Claude Code's example HIPAA settings files, published in the anthropics/claude-code GitHub repository, don't cover sessions that never read the computer's settings. Their README names three kinds: the Claude Code GitHub Action, personal accounts on unmanaged computers, and browsers or other apps. It leaves those sessions for the organization's identity provider and network controls to handle.